Handing a colleague the job of managing members in a Claude Enterprise organization is done in claude.ai organization settings, not in code. The role involved, `membership_admin`, is administrative, like `owner` and `primary_owner`, and the Admin API neither grants these roles nor changes or removes the people who have them. What a script can set, on a new invite or on an existing member, is limited to `user` or `managed`.